At a logistics company, the head of corporate development has one week to prepare an acquisition shortlist. She needs candidate companies, a view of who owns them and how they perform, a file for the board, and names of people to call. Her question is whether one tool can cover all those steps.

According to its listing in the Claude marketplace, the Grasp connector is meant to run deal research end to end. The listing names five kinds of work. Users can build target, buyer and transaction lists, and then refine those lists with structured research. They can analyse financials and ownership, query and export data tables, and pull company profiles or decision-maker contacts. For her shortlist, that means a target list first, then refinement and the financial and ownership analysis, an exported table for the board, and contacts for outreach.